**Startup model checks when the unpinned default is unavailable**

The startup model checks in Claude Code cover the case where nothing is pinned and the default model isn't available in the project on Google Cloud's Agent Platform, formerly Vertex AI. Claude Code displays a notice and runs that session on an earlier model version. If no Opus version is available, it uses a Sonnet model instead. Two actions end the notice: enabling the model that the notice names, or pinning a version of that model.